# Context and memory in Claude Code, versions 2.1.72 to 2.1.75

Four consecutive Claude Code releases in March 2026 adjusted how much Claude could hold in context, how users inspected that context, and what reached Claude from stored files.

## Capacity

The 1M context window for Opus 4.6 had required extra usage. Claude Code 2.1.75 (March 13, 2026) made it the default for subscribers on three plans: Max, Team, and Enterprise.

## Inspection

A day earlier, version 2.1.74 (March 12, 2026) gave the `/context` command actionable suggestions. It began identifying context-heavy tools, memory bloat, and capacity warnings, and it attached specific optimization tips to them.

## Memory files

Two changes concerned memory. Version 2.1.74 added the `autoMemoryDirectory` setting, which sets a custom directory for auto-memory storage. Version 2.1.75 then put last-modified timestamps on memory files. The purpose of the timestamps was to help Claude reason about which memories were fresh and which were stale.

## Comments in CLAUDE.md

Claude Code 2.1.72 (March 10, 2026) changed the treatment of HTML comments in a CLAUDE.md file. Consider this content:

```markdown
Run the test suite before committing.
<!-- Revisit this rule after the test refactor. -->
```

After the change, when CLAUDE.md was auto-injected, the `<!-- ... -->` comment was hidden from Claude and the first line was not. The hiding applied only to auto-injection. The comment stayed visible when the file was read with the Read tool, so a comment is not a way to keep text out of Claude's sight altogether.